Two product teams at an elevator-maintenance company each have a Claude Console organization linked to the company's parent organization. One team already has activity recording available, while the other team's admin hunts for a switch so his dispatch tool can list events too.

Contract terms explain the difference here. The first team accepted the Enterprise Frontier Safeguards (EFS) and Enterprise Data Controls terms, and accepting them turns on the Compliance API for an organization.

The second team's organization is linked to a parent and has no EFS. In that arrangement there is nothing to turn on in Claude Console. The admin asks whoever manages the parent organization to enable the Compliance API, or contacts the account team. Enablement at the parent level cascades to every linked organization.